**I've been asked to optimize our dynamic workflow runs in Claude Managed Agents, and I have a list of ten tweaks. Which should I try first?**

None of them yet. The first step is to read the workflow that the agent wrote. That holds whichever goal you were given: making the run cheaper, making it faster, or improving its quality. Read first, and change things afterward.

In a dynamic workflow, the agent runs many agents in phases as a background run, and the agent is the author of that workflow. Your ten tweaks can then be judged against what the agent actually wrote. If a tweak means changing the agent's config, update the existing agent rather than creating another. A change produces a new version, so you can roll back if it regresses.